When the daily certificate renewal plays no part in a Claude Enterprise MCP tunnel install and both certificate dates are ones you chose, the install is on the **Your own server certificate** option. Renewing the server certificate falls to you, as does replacing the certificate authority (CA) behind it. Anyone who deployed the tunnel stack with `kubectl apply` is always in this situation.